**Worked example: rotating an SSO certificate on a Claude Enterprise plan**

Priya is an Owner of a Claude Enterprise organization. It uses single sign-on (SSO) over SAML, and **Require SSO for Claude** is turned on. In her company's Identity Provider (IdP), she notices that the X.509 signing certificate expires next month. Whenever that certificate expires or is rotated, Claude needs the update for SSO to keep working, so she schedules the rotation now.

After the certificate is rotated in the IdP, she does the following:

1. She opens claude.ai/admin-settings/organization, the settings page for Team and Enterprise plans. For a Claude Console organization, the page is platform.claude.com/settings/identity.
2. Under **Authentication**, she clicks "Manage SSO."
3. She finds the **Metadata configuration** section, clicks "Edit," and updates the certificate information.
4. She saves her changes.
5. On the same page, she clicks "Test sign-in" to confirm that everything works.

Step 3 would differ on an OpenID Connect connection. Those connections don't use a certificate, so she would replace the expired client secret with the new one from the IdP. The client secret likewise has to be updated whenever it expires or is rotated.

Had Priya waited until after the expiry date, she could not have followed these steps. With Require SSO on, every sign-in option routes through SSO, so an expired certificate or client secret keeps the whole organization out, Owners included. Recovery then means contacting Support from an Owner's or Primary Owner's email address.